At a nonprofit that runs a volunteer-scheduling website, the senior engineer signs off on dozens of small changes each week. She wants the team's rules about acceptable changes written down once, stored beside the code, and applied without her clicking approve every time.

Claude Approvals does this. It is an agent in Claude Ship, which Anthropic announced on November 23, 2026 for GitHub repositories on Team and Enterprise plans, and it was released in public beta. The team writes an approval policy as a file in the repository, and Claude Approvals applies it. According to Anthropic, the agent is designed to approve only the changes that the policy allows. Her team's work is therefore to decide which changes qualify and write that into the file. The agent starts once the policy file is merged to the default branch.